**Showing a user's video in your own window without rendering it yourself**

To have a participant's video drawn straight into a Windows window, an app on the Zoom Video SDK passes three things to the SDK: the window handle, an aspect option and a resolution option. It first fetches the user's canvas, then subscribes, checks the returned `ZoomVideoSDKErrors` against `ZoomVideoSDKErrors_Success`, and later unsubscribes with the same handle.

```cpp
// user is an IZoomVideoSDKUser
IZoomVideoSDKCanvas* canvas = user->GetVideoCanvas();
ZoomVideoSDKErrors err = canvas->subscribeWithView(
    hwnd, ZoomVideoSDKVideoAspect_PanAndScan, ZoomVideoSDKResolution_Auto);
// To stop
canvas->unSubscribeWithView(hwnd);
```

This sequence is the Canvas API, as documented in the partner-built Zoom plugin in Anthropic's knowledge-work-plugins GitHub repository.